**Who invoked a computer tool call**

A tool call in the Claude Messages API's computer toolset can come from the model itself or from a server tool acting on the model's behalf. To tell these apart, read the block that describes the call, for example a `ComputerDoubleClickToolUseBlock` or a `ComputerLeftClickDragToolUseBlock`. The invoking party is recorded there in a value of type `ToolUseCaller`, held in the field named `caller`.

```
caller: ToolUseCaller
```